**Worked example: a two-product video with the QuickDesign skill**

Suppose a user asks Claude, working with the QuickDesign skill from the anthropics/claude-plugins-community GitHub repository, for a multi-segment video that shows two products and keeps one voice throughout. The user names no model. Claude considers `seedance-2.0-i2v`, which is Seedance 2.0 Image-to-Video, or i2v.

The skill's model card for i2v offers two QuickDesign CLI commands for reference, the first for cost and the second for the model's registry entry:

```bash
quickdesign cost seedance-2.0-i2v -d 12 -r 1080p
quickdesign video models | jq '.data[] | select(.slug=="seedance-2.0-i2v")'
```

The inputs are the first obstacle. The i2v model is limited to a single `--image`, with no `image_urls[]` array, no `audio_urls[]` and no `video_urls[]`.

Next, Claude sets the request against the three primitives that the skill depends on. Two products call for a repeatable `--reference-image` flag. A steady voice across segments calls for `--reference-audio` voice continuity. The third primitive is the `@Image1` reference grammar. According to the skill, `seedance-2.0-r2v` (Seedance 2.0 reference-to-video, or R2V) preserves all three, while i2v gives up every one of them silently.

The skill's instruction then settles the procedure. Claude is not to pick i2v autonomously. In line with cardinal rule #0 of the skill's SKILL.md, it either defaults to `seedance-2.0-r2v` or puts the choice to the user through `AskUserQuestion`, leaving any selection of i2v to the user's explicit answer. For this request, Claude defaults to R2V.